**I thought Office always collects telemetry in the background. So why does the Office Telemetry Log show nothing from yesterday's Claude for M365 freeze?**

Collection for this log is off until someone enables it. Microsoft Learn's deployment page for Office Telemetry Dashboard states, "By default, data collection is disabled in Office." An administrator has to turn on the `EnableLogging` policy before the Office Telemetry Log records any events, so a freeze that came earlier won't appear. After enabling it, open this folder on the Windows device:

```text
%localappdata%\Microsoft\Office\16.0\Telemetry
```

For yesterday's incident, use other records: Reliability Monitor (`perfmon /rel`), the Application log in Event Viewer, Windows Error Reporting files, and the transcript from the Claude pane.